**Q: If growth is 5%, can the Excel demo agent in claude-agent-sdk-demos just multiply by 1.05 inside the formula? It's still a formula, after all.**

Not in a financial model. The demo's `xlsx` skill tells Claude to place all assumptions, such as growth rates, margins and multiples, in separate assumption cells. Formulas should then use cell references instead of hardcoded values.

The skill's own example covers this exact case. It says to use:

```
=B5*(1+$B$6)
```

instead of:

```
=B5*1.05
```

In the preferred version the growth rate lives in cell `$B$6` and the formula points to it. The rejected version buries the rate in the formula as a fixed number.